**Timeline: how League committed to Claude**

League is a healthcare company whose products run on protected health information. Anthropic's Claude Enterprise case study on League describes its move to Claude in the following stages.

**Before the rollout.** Employees had AI assistants, but every new tool had to clear a high compliance bar before touching real work, and adoption stayed cautious. Security reviews backed up about three weeks. Signy Roland, League's AVP of AI Transformation, said the tools created "tiny little pockets of efficiency" and added, "But it wasn't transformational by any means."

**December.** A new generation of Claude models arrived, and teams that were already experimenting saw a step change in what agents could carry. Leadership chose not to run the formal head-to-head evaluation that enterprises usually hold before picking a tool, and committed to Claude instead.

**Signing and security work.** League signed its Claude Enterprise agreement on a Friday, and the whole company was live by Monday. The security foundation for company-wide AI access took longer, less than a quarter by Roland's account. League set strict limits on what agents could do while the controls were being put in place, and it keeps patient data in a separate environment that Claude cannot access.

**March.** League held the Accelatron, a 48-hour company event. Teams were told to pull real problems from their backlogs and try to reach production within 48 hours. They shipped real fixes and features that week, and that speed became the new expectation.

**The four months after the Accelatron.** The case study reports that product development cycle times, measured from idea through pull request, fell by half.